`read:plugins`, `read:org_audit` and `read:compliance_org_data` each allow a key to download, through the Plugins API, the files of plugins in members' personal marketplaces. A marketplace is a container of plugins, and each member of a Claude Enterprise organization can have personal ones. The access covers files that claude.ai's admin settings do not show. The Compliance API Activity Feed can record such downloads, but a record is not guaranteed.